The `autoModeRules` object in Claude Desktop on 3P (third-party mode, since version 6.28899.2) holds four lists, each a string array, that shape Auto mode, the mode where Claude decides which actions need approval.

- `allow` lists exceptions to the soft deny rules.
- `soft_deny` lists actions that Auto mode blocks unless the user asked for them.
- `hard_deny` lists actions that Auto mode blocks even when the user asked for them.
- `environment` lists the hosts, repositories and services that Auto mode trusts.

```json
{
  "allow": ["$defaults"],
  "soft_deny": ["$defaults"],
  "hard_deny": ["$defaults"],
  "environment": ["$defaults"]
}
```

Here `$defaults` keeps the built-in rules, and the organization's lines follow it.